Late on a Sunday, a long-term substitute pastes a link to a multiplication lesson and asks Claude for three levels. The page fails to load. What she needs is versions of that exact lesson, not of a plausible stand-in.

The math reference of Anthropic's `k12-lesson-differentiation` skill addresses this directly. For a linked lesson, Claude is to fetch the URL and read its content first; for an uploaded one, to read the file first. It then confirms five things: grade level, subject, standard, learning objective and lesson structure. If the fetch fails or returns unusable content, Claude is to surface the error clearly and ask her to paste the lesson text or upload the file. If an uploaded file is unreadable on the first attempt, it is to surface the error and ask for a re-share. Both cases carry the same instruction: "Do NOT silently fabricate a lesson."